# Troubleshooting: streaming is on, but the screen is blank

**Symptom.** An application streams from the Claude API with thinking on, yet nothing appears for many seconds at the start of a reply. In an agent loop on Opus 5.5 or Sonnet 5.5, the interface also goes quiet between tool calls.

**Cause.** The `display` field of the `thinking` setting is `"omitted"` unless you change it. With that value the API sends no thinking to the client, so there is nothing to show until the model finishes thinking. The silence inside agent loops has the same origin: the short progress updates that Opus 5.5 and Sonnet 5.5 write between tool calls arrive as thinking, and the default hides them.

**Fixes.** For an agent that someone follows on screen, show something while it thinks. There are three ways.

1. Stream a readable summary of the thinking as it happens:

   ```python
   thinking = {"type": "adaptive", "display": "summarized"}
   ```

2. Use the `"updates"` display value. It keeps the reasoning hidden and returns the progress notes in readable form. This value is in beta and requires the `thinking-display-updates-2026-08-18` header.

3. Render your own status line naming the tool that is running, such as "Searching the ledger…". No API setting is involved.

**A different approach on Sonnet 5.5.** The setting `thinking: {"type": "between_tools"}` removes the empty screen by skipping the up-front think instead of showing it. It works only at `high` effort or below, and it saves time only when a reply would otherwise open with a long think. It can cost accuracy: in a memo test in the Claude Cookbook (November 2, 2026), Sonnet 5.5 got 3 of 5 decisions right with `between_tools` and 5 of 5 with adaptive thinking. Check it against your own evals before relying on it.